Tenants of an apartment building can ask a chat assistant anything, and its developer includes the building's utility spreadsheet with every request just in case. Most questions are like "when is recycling day?" and involve no calculation, yet execution time keeps accumulating.

The cause is how the Claude API's code execution tool treats files. Files included in a request are preloaded onto the sandboxed container, so execution time is billed even when Claude never calls the tool. The usual terms apply: a 5-minute minimum, 1,550 free hours per organization each month, then $0.05 USD per hour, per container.

The developer can include the spreadsheet only in requests that need its numbers. This time-based billing applies to requests without `web_search_20260209`, `web_fetch_20260209` or a later version. When one of those tools is present, code execution adds nothing beyond token costs.